**24/7 managed detection and response for Claude usage**

An organization that wants a provider to investigate and respond to Claude-related threats and policy violations on its behalf, around the clock, can get that from eSentire Atlas. The service takes in Claude conversation content and activity events and matches them against telemetry from endpoints, identity systems, and the cloud. Its data comes through the Claude Compliance API, which Anthropic offers to Claude Enterprise plans and Claude Platform customers so that security tools can monitor Claude. Prompts and model responses from Claude Platform are not exposed by that API.